Henrik, a technical writer, is packaging a large set of regional templates and instructions for agents to pull from his company's server. He needs to know how many files and how many bytes one package can hold and still work in conforming apps.

SEP-2640, the MCP Skills Extension proposal (created 2026-04-23, status Final), fixes two limits for each skill, a directory with a `SKILL.md` and supporting files:

| Limit | Value | Counted over |
| - | - | - |
| Resources per skill | 512 entries | Entries of `resources`, `SKILL.md` included |
| Total file size per skill | 16 MiB (16,777,216 bytes) | Sum of `size` over `resources` |

The `resources` array lists every file with its byte length in `size`. Because `SKILL.md` counts as one entry, Henrik has room for 511 other files. Files of nested skills also appear in the enclosing skill's `resources`.